While cleaning up a news-tagging pipeline, a developer finds Claude calls going to several similar-looking Google hosts. She wants to know whether these are different products or one.

They can all be the same offering. Claude Models on Google Cloud (Google managed), where Google operates Claude models as part of Agent Platform, receives requests at any of these Agent Platform hosts:

```text
aiplatform.googleapis.com
aiplatform.us.rep.googleapis.com
aiplatform.eu.rep.googleapis.com
{region}-aiplatform.googleapis.com
```

The path gives a second check. It contains `.../publishers/anthropic/models/{model}`, so the model name sits in the URL, and it ends in `:rawPredict` or `:streamRawPredict`. The second ending is the streaming endpoint.

If every logged URL matches this pattern, the whole pipeline is on the Google managed offering. A call to `claude.googleapis.com` would mark the other one, Claude Models on Google Cloud (Anthropic managed).